**Attributes of an `sshConfigs` entry**

`sshConfigs` entries define SSH connections for Code in Claude Desktop on 3P (third-party). Three strings are required: `id`, an identifier of your choice that is unique in the list; `name`, shown in Code's environment menu; and `sshHost`, a host, user@host, or alias from the user's `~/.ssh/config`. A user's entry with the same ID in Claude Code's user settings replaces yours. Optional attributes are `sshPort` (integer, 1 to 65535), `sshIdentityFile` (private key path on the user's device) and `startDirectory` (folder on the host where sessions start, beginning with `/` or `~/`).

```json
{
  "id": "build",
  "name": "Build server",
  "sshHost": "build.corp.example.com"
}
```